**I enabled extended thinking for a new Claude task and the reasoning looks really thorough. Good enough to keep it switched on?**

Not yet. Seeing reasoning text appear is no substitute for evaluations. You pay for every thinking token, so the question is whether the answer is better than the one you get without thinking, and your evaluations are the judge of that.

Each time you enable extended thinking (Claude's step of reasoning before its final response) on a new task, do two things before deciding the setting stays. First, read the reasoning content on a few representative requests. Second, re-run your evaluations and compare the results against the accuracy the task needs.